**Q: Does the Python SDK have something that merges Claude Managed Agents stream previews with the final message, or do I hand-roll it? And can my threads share one?**

Use `accumulate_managed_agents_event` from `anthropic.lib.sessions`. It folds `event_start`, `event_delta` and the buffered event (the complete `agent.message`) into one snapshot, and it replaces the preview when the buffered record arrives. Don't share it: run one accumulator per stream connection, so the coordinator's stream and each child thread's stream keep their own snapshot. Managed Agents calls need the `managed-agents-2026-04-01` beta header.

```python
from anthropic.lib.sessions import accumulate_managed_agents_event

snapshot = None
with client.beta.sessions.events.stream(
    session.id,
    event_deltas=["agent.message"],
    betas=["managed-agents-2026-04-01"],
) as stream:
    for ev in stream:
        if ev.type in ("event_start", "event_delta", "agent.message"):
            snapshot = accumulate_managed_agents_event(snapshot, ev)
        elif ev.type in ("session.status_idle", "session.status_terminated"):
            break
```